Screenshots in a shared setup guide don't match what one admin at a packaging-design agency sees: an extra box about health information has to be ticked before the safeguards can be enabled on a workspace.

The box is expected for certain organizations that already have access to Enterprise Frontier Safeguards (EFS, in beta) on Claude Models on Google Cloud (Anthropic managed). It appears when the organization has both a Business Associate Agreement (BAA) with Anthropic and a Legacy Zero Data Retention (ZDR) arrangement. In that case the Claude Console shows a required checkbox about protected health information (PHI) each time EFS is turned on for a workspace, so it returns for every further workspace. EFS isn't covered under the BAA, and PHI must not be sent to an EFS workspace.